**Q: We have Claude Mythos 5.2 sessions we can't restart, and the advisor `model` has to change in them. Any escape hatch?**

One exists, in beta. The advisor tool's `model` is part of `tools`, so on Claude Mythos 5.2 or Claude Fable 5.2 a request that sends earlier thinking blocks back after the change fails the prefix check (the test that nothing before a thinking block has changed) and returns a 400 error.

Send the `thinking-binding-controls-2026-08-01` beta header and set `thinking.block_binding.prefix_mismatch_behavior` to `"drop_block"`. The affected thinking blocks are dropped, the request continues, and the response lists them in `input_transformations`. Treat this as a stopgap, because dropping blocks can raise output tokens. Making the change only in new conversations avoids the error.